Getting Claude Code's `bypassPermissions` warning back after accepting it takes one edit. Open `~/.claude/settings.json` and either delete the entry that recorded your acceptance or change it as follows:

```json
"skipDangerousModePermissionPrompt": false
```

The warning is the dialog about accepting responsibility for actions taken without permission checks. Should it stay hidden after the edit, look for `skipDangerousModePermissionPrompt` in the other settings files that can carry it.